**`mcpdo events/stream`**

`mcpdo events/stream <name> [key:=value…]` opens a push subscription on an existing connection and writes one line per message until Ctrl+C. The message kinds are `subscribed`, `active`, `event`, `gap`, `error` and `reconnect`. Adding `--cursor` resumes from a position.

```bash
mcpdo @my-server events/stream incident.created
```

If the server ends the subscription, the final line is `terminated`, with the reason, and the command exits, so a script reading to EOF sees the end. `mcpdo` is the experimental MCP Inspector client; the command needs the Events extension on a modern (2026-07-28 or later) connection.